**What kinds of tools can I hook up to the design plugin in Anthropic's knowledge-work-plugins repository? I'm new to this and want the full list.**

The design plugin defines six connector categories. Each one has a placeholder, written with two tildes, that the plugin's files use to stand for whichever tool you connect in that category:

- Chat is written `~~chat`.
- Design tool is written `~~design tool`.
- Knowledge base is written `~~knowledge base`.
- Project tracker is written `~~project tracker`.
- User feedback is written `~~user feedback`.
- Product analytics is written `~~product analytics`.

Tools connect through MCP servers, and any MCP server in a given category works.